**Correct result, too much overhead**

A hobbyist named Owen asks Claude Code to tidy the stylesheet of his photography site. The result is exactly what he wanted, but the job took longer and used more tokens than a small cleanup seemed to deserve. He wonders whether he should explain his project in more detail next time.

More explanation addresses a different problem, where Claude lacked information and built the wrong thing. When Claude Code gets a task right but spends more time, tokens or permission prompts than the task was worth, the fix is to change a default.

For spending, Owen can look at the effort level, which still leaves the pace to Claude. If he wants a limit that Claude Code applies itself, the options are a spend limit he sets, or `--max-turns` or `--max-budget-usd` used with `-p`.